The `model.inference_geo` field lives on the agent in Claude Managed Agents (beta) and determines the geography in which the model's inference runs. It is the platform's setting for data residency. The agent's value is not final for every run, because an individual session can override it. A roster uniformity rule also governs the field, so take that rule into account when the agent's multi-agent setup uses a roster.